To triage a Zoom Video SDK app on Android before debugging it in depth, begin by confirming the integration surface. Check the required credentials next, then the lifecycle order, then event/state handling, and then cleanup together with upgrade posture. Once those five confirmations are done, run quick probes and consult a fast decision tree. This ordering comes from the Video SDK Android 5-Minute Preflight Runbook in the partner-built Zoom plugin, found in Anthropic's `anthropics/knowledge-work-plugins` GitHub repository.